Research preview MCP tunnels in claude.ai have more than one leak procedure, so an Owner has to pick the right one from what the tunnel's page displays. Look for a banner, such as "This is a beta tunnel", or for a token, such as a **Beta token**. Those items decide which steps apply. The marker to disregard for that choice is the **Beta** badge.